Not every request calls for the most thorough response Claude can give. Sorting short messages into categories, for example, may be a case where a developer cares more about using tokens efficiently than about depth. Claude Platform has a setting for this choice, which controls how many tokens Claude spends on a response. That setting is named effort.